**Thinking blocks: summaries, signatures and the return trip**

Thinking blocks are the parts of a Claude API response that relate to Claude's reasoning before an answer, on supported models such as `claude-opus-5-6`. They come with summaries and with signatures, and an application can send the blocks back to the API. The summary is not the measure used for billing. Producing it is free of charge, while a returned block that stays in the context is billed as input tokens at the length of the full thinking. Blocks that the API strips or drops carry no charge.